**Recognizing a browser tool call in the Claude Messages API**

A block with `type: "tool_use"` and `toolset_name: "browser"` represents a browser tool call, and its `name` tells which tool: for example `"read_network"`, `"read_page"`, `"right_click"` or `"screenshot"`. The remaining fields are an `id` string that follows the pattern `^[a-zA-Z0-9_-]+$`, a `caller`, and an `input` specific to the tool. The types for those four names are `BrowserReadNetworkToolUseBlock`, `BrowserReadPageToolUseBlock`, `BrowserRightClickToolUseBlock` and `BrowserScreenshotToolUseBlock`.

```
BrowserScreenshotToolUseBlock
  type: "tool_use"
  id: string
  caller: ToolUseCaller
  input: BrowserScreenshotInput
  name: "screenshot"
  toolset_name: "browser"
```